**In the session webhooks I get from Managed Agents, `data.id` and `data.session_id` hold the identical string. I picked `id` because it's shorter. Any reason to switch?**

Yes: `data.id` is deprecated. In Claude Managed Agents webhook payloads, the field to use is the ID named for the resource, so `data.session_id` for a session event, or `data.vault_credential_id` for an event like `vault_credential.refresh_failed`. A session payload can show the same `session_01XYZ...` value in both places, but only the named field is the recommended way to look up the resource.

In the Python SDK the change is one word:

```python
session = client.beta.sessions.retrieve(data.session_id)
```

Don't confuse `data.id` with the top-level `id`. That one is the event ID (prefixed `whe_`), and you should keep using it for deduplication.